**Q: Forecasting with the Claude Sales plugin: what goes in, what comes out?**

Use the `/forecast` command. Its input is either a CSV file or a description of your pipeline, so a spreadsheet export and a written account of your deals are both acceptable starting points. Its output is a weighted sales forecast laid out in three scenarios: best, likely and worst. The Sales plugin, listed in the Claude marketplace, lets `/forecast` run standalone on web search and what you provide. As with the plugin's other commands, it becomes more capable when a CRM (customer relationship management system), email and other tools are connected.